A developer of a homework-help product, built on a self-hosted Claude Managed Agents server, wants tutoring agents to read only a handful of educational sites. She also has a list of answer-mill sites to keep out, and she drafts a configuration that includes both lists.

Two server settings govern domains for the `web_search` and `web_fetch` tools, and she has to pick one. `web_tools.allowed_domains` limits agents to the domains that she lists and their subdomains. `web_tools.blocked_domains` blocks the domains that she lists. The two can't be combined. For the tutoring product, the allowed list fits: it confines agents to the educational sites, covers their subdomains without separate entries, and leaves the answer-mill sites out because they aren't listed. She adds `web_tools.allowed_domains` and applies the change.